Who decides whether a tool gets called in a Claude API request? Unless the request says otherwise, Claude does. A developer can change that in three ways: demand some tool (`{"type": "any"}`), demand one particular tool (`{"type": "tool", "name": "..."}`), or forbid tools (`{"type": "none"}`). The two demanding forms are not accepted by every model; Claude Opus 5.6 and Claude Sonnet 5.5, among others, reject them with a 400. All of these options are values of `tool_choice`, whose default is written like this:

```json
"tool_choice": {"type": "auto"}
```